**Removing the `*.frame.claudeusercontent.com` egress requirement in Claude Code**

Outbound access to `*.frame.claudeusercontent.com` stops being required in a Claude Code self-hosted environment (public beta for Team and Enterprise) once the Artifact tool is switched off at the runner. Turning it off there wins over whatever the organization's admin has configured, so sessions lose the tool either way. Both effects come from one environment variable, `CLAUDE_CODE_DISABLE_ARTIFACT`, set on the runner process:

```bash
export CLAUDE_CODE_DISABLE_ARTIFACT=1
```